A finance controller packaged her monthly reporting routine as a skill, with an Excel template inside. Earlier in the year she could not save it, so she kept the template in a shared folder and attached it by hand each month.

For third-party (3P) deployments, Claude Desktop v20.3155.1 (2026-12-24) changed skill scanning, the security check controlled by `skillScanningEnabled`. People could now save skills that contain Office files, most kinds of programs, and most archives other than .zip. If the scan passed such a skill, people saw a caution on it. The controller could put the template back into the skill and save it, and the caution showed although the scan had passed. Version 20.10192.0 (2026-12-29) changed this further: most Office files and databases no longer brought a caution.